Claude's advanced Research, the mode that investigates a request in depth and compiles a report, delivers its results in five to 45 minutes, according to Anthropic's May 1, 2025 announcement. Most reports complete in five to 15 minutes. For more complex investigations Claude may take up to 45 minutes, on work that Anthropic said would typically take hours of manual research.